Cost-only mode is how a Claude API effort sweep (a comparison of several effort settings on the same tasks) runs when outputs cannot be graded. The configuration matrix stays the same, but the report has no pass-rate column. For each task, it lays the outputs from every effort setting side by side so a person can judge quality. The report should state plainly which mode ran, and no grader should be invented to fill the gap.